`upbound-hub` is a skill included in the Upbound plugin in the Claude marketplace. Its job is to query and mutate Upbound Hub, meaning that it covers changing things in the Hub as well as reading from it. The skill's description identifies Upbound Hub as the central API for an Upbound Platform deployment. On the plugin's page, `upbound-hub` appears under "What's included" with the label Skill.